Retrieve a Memory Store, the Claude API's beta endpoint `GET /v1/memory_stores/{memory_store_id}`, has an example 200 response with eight fields: `id`, `archived_at`, `created_at`, `description`, `metadata`, `name`, `type` and `updated_at`. A memory store is a named container for agent memories in Claude Managed Agents. In the example, `metadata` is an object of string values and `type` is `"memory_store"`.

```json
{
  "id": "id",
  "archived_at": "2019-12-27T18:11:19.117Z",
  "created_at": "2019-12-27T18:11:19.117Z",
  "description": "description",
  "metadata": {
    "foo": "string"
  },
  "name": "name",
  "type": "memory_store",
  "updated_at": "2019-12-27T18:11:19.117Z"
}
```